Entry EBITDA (earnings before interest, taxes, depreciation and amortization), valuation and financing assumptions are what Claude is instructed to request from a user who starts a private equity returns model without supplying deal parameters. That request applies only when the parameters are missing; if the user has provided them, the instruction is to work from those. This input rule belongs to the `/returns` slash command, defined in `plugins/vertical-plugins/private-equity/commands/returns.md` in the private-equity plugin of Anthropic's GitHub repository anthropics/financial-services.